**Worked example: one board meeting, three Skills at Airtree**

Airtree, a venture capital firm, uses Skills in Claude Cowork to automate routine tasks. Partner Jackie Vullinghs described three of them to Anthropic. This example follows them through a single board meeting of a portfolio company.

**Step 1: gather and compare.** The board meeting preparation Skill collects four kinds of input. It reads all the board materials in the company's Google Drive folder, searches Slack for references to the company and updates about it, browses the web for recent competitor news and market developments, and looks at public market comparables in the competitor set. It then checks all of this against the previous board preparation to track what has changed, which commitments were made and what remains outstanding.

**Step 2: add what is particular to the company.** A second Skill pulls in company-specific insights. These are business model context, key financial metrics, the competitor set and the recurring watch items for that company.

**Step 3: close the loop after the meeting.** The Board Summary Skill cross-references the notes captured during the meeting with the prep documents and identifies which items were covered and which are outstanding. Two key outputs follow:

- *A Slack summary.* A summary of roughly 250 words goes to a Slack channel when the user says "Send."
- *A detailed meeting record.* Acting like an analyst agent, it updates the board prep with everything learned and saves it to the relevant Google Drive folder.

**Reported time savings.** By Airtree's account, a board meeting summary that took 30 minutes to write was done in two minutes. The investment team also reported that market and competitor research that would have taken two days, and pre-meeting research that took an hour a day, were each done in minutes.